`write_to_file()` saves the content returned by a Claude Files API download to disk in the Anthropic Python SDK. It follows a call to `client.files.download()`, which works only for files created by skills or the code execution tool:

```python
file_content = client.files.download(file_id)

file_content.write_to_file("downloaded_file.txt")
```

Take `file_id` from the `bash_code_execution_tool_result` content block of the Messages response in which the file was created.